**We edit agent prompts weekly through Terraform. Is there one pattern that keeps subagent lists and deployments current?**

Yes: set `version` to the agent resource's own `version` attribute. Every change to an agent publishes a new version, and the Anthropic Terraform provider carries it into anything that references the attribute.

As an entry in a `predefined_agents` list within an agent's `multiagent` settings:

```hcl
{ agent = { id = anthropic_beta_agent.researcher.id, version = anthropic_beta_agent.researcher.version } }
```

An apply that changes the researcher also updates the list. In an `anthropic_beta_deployment`:

```hcl
agent = { agent = { id = anthropic_beta_agent.reporter.id, version = anthropic_beta_agent.reporter.version } }
```

Here an apply that changes the reporter also moves the deployment to the new version.